**If the next check comes back quiet, does the agent restart?**

*Self-hosted Claude Managed Agents. Also: can I pause one manually before automatic pause kicks in?*

A later check won't bring it back. When risk detection pauses an agent automatically, which happens when automatic pause is on and a check finds three or more high-risk sessions in 24 hours, the agent stays paused until an administrator resumes it.

On your second question, yes: you can pause a flagged agent yourself. Be aware that a pause stops the agent's running sessions, so look at what it's working on and what the findings say before you act.